The session is the Claude Managed Agents (beta) resource that actually runs an agent. Each one is a single instance of the agent placed inside an environment. Neither the agent nor the environment is defined by the session: both are separate resources that the developer creates first, and the session references them by ID. As the developer interacts with the agent again and again, the session maintains the conversation history across those interactions.